**Q: Am I right that the IronFlock connector gives Claude a tool for running SQL? And what else is there apart from the app and release tools?**

You are right: `execute_sql` is in the tool list of the IronFlock connector on the Claude marketplace. Grouped by name, the other tools outside apps and releases include:

- Alarms and transformations: `create_alarm`, `delete_alarm`, `delete_transform`
- Cost: `estimate_project_cost`
- Appliances: `get_appliance_health`, `get_appliance_logs`
- Documentation: `docs_search`
- Charts, boards and dashboards: `ask_board_builder`, `describe_chart_types`, `get_dashboard_details`, `get_dashboard_image`

IronFlock connects Claude to industrial machines, IoT devices and operational data, and using these tools requires an IronFlock account and API key.